Twice a month, the developer behind a veterinary clinic network's back-office app copies Claude figures into a spreadsheet by hand. The owners ask two things: how much each team's project uses Claude, and what that use costs.

Claude Platform's Usage and Cost Analytics API can report both by project and by project tag, a key and value pair such as `cost_code` and `CC-4410`. The usage endpoint and the cost endpoint accept the same group and filter parameters, so one query string serves both reports:

```text
group_by[]=claude_project_id
```

She sends it to the usage endpoint for one usage row per project, and to the cost endpoint for one cost row per project. Reporting by project and project tag is a beta feature, and its beta header is `analytics-usage-cost-2026-08-24`.